**`spire-server entry create` with a single-node parent**

`spire-server entry create` registers a workload in SPIRE so that it can federate with the Claude API. This invocation covers a Kubernetes pod in namespace `inference` running as service account `worker`:

```bash
# NODE_UID comes from:
#   kubectl get node <node-name> -o jsonpath='{.metadata.uid}'
spire-server entry create \
  -spiffeID spiffe://prod.example.com/ns/inference/sa/worker \
  -parentID spiffe://prod.example.com/spire/agent/k8s_psat/prod-cluster/NODE_UID \
  -selector k8s:ns:inference \
  -selector k8s:sa:worker
```

Note the limit of the `-parentID` value: it is the auto-generated agent ID of one node. Matching workloads on every node requires a node alias as the parent.